**Q: Our compliance export has rows like `platform_dream_created`. What on earth is a "dream," and are there other events like this one?**

A Dream is an asynchronous memory-consolidation job. The Claude Compliance API activity feed (`GET /v1/compliance/activities`) tracks Dreams with three activity types:

- `platform_dream_created`: a Dream was created.
- `platform_dream_cancelled`: a Dream was cancelled before it completed.
- `platform_dream_archived`: a Dream was archived.

Note the spelling `cancelled`, with two l's, when you pass the type to the `activity_types[]` filter. Each of the three activities includes a `dream_id`, so you can match the creation of a job with its later cancellation or archiving by comparing that value across rows.